A grant-writing app asks a Claude Managed Agents (beta) agent to screen hundreds of funding calls, then emails the user when it finishes. The developer's workaround is to sleep for a while after the background job ends, hoping the agent has wrapped up.

A precise signal exists. The job is a dynamic workflow run, and when it ends the agent receives an ending notice and takes a turn on it. The session emits no `session.status_idle` with `stop_reason` `end_turn` until the agent has read that notice. Work is done at the first such idle with no run open. The agent can start another run during its turn, so the app checks its open runs again at that idle.

In the Python SDK, with `open_runs` holding IDs added at `workflow_run.created` and removed at `workflow_run.status_ended`, the event loop's `match event.type` branch is:

```python
case "session.status_idle":
    if not open_runs and event.stop_reason.type == "end_turn":
        break
```